Claude's `xlsx` skill, Anthropic's Excel skill, takes formatting and chart requests written in plain language in the prompt. The portfolio example in the Claude Cookbook notebook "Claude Skills for financial applications" asks for conditional formatting with green for gains and red for losses, a bar chart of the top 5 holdings by value, and a pie chart of sector allocation.

```text
Apply conditional formatting: green for gains, red for losses.
Add a bar chart showing top 5 holdings by value.
Include a pie chart of sector allocation.
```